What should Rust code do when a pending Claude API call is no longer wanted, say because a newer question has replaced the one being answered? With the Anthropic Rust SDK (beta), the answer is to drop it. This holds for a stream returned by `client.messages().create_stream()` that is still delivering events, and equally for any other request that has not yet finished.